Halima writes interface copy for a museum's ticketing site. Each time she spots an awkward label in the team's prototype, she messages the product manager, who fixes it a day later. She would rather fix the wording herself.

The product manager can open Share in Claude Design and give her "Can edit" access. People with that access change the design themselves and add notes on the canvas, so Halima can double-click a label to retype it and leave a note explaining her choice.

One ability depends on membership. Editors who belong to the product manager's organization can also send a comment to Claude as a request: they turn on comments, click an element, write what they want and keep Send to Claude checked. That ability is granted to editors inside the organization, and Halima works there, so she has it.